**Worked example: setting up Claude for a new engineering team**

An administrator is scripting the setup for a new team in Claude Enterprise. The team needs a group, its own Claude Code managed settings, and Claude in its Slack channel. One Enterprise Admin API key can do all three jobs if it holds the right scopes, the permissions attached to a key.

**The group.** The script first checks for an existing group using `read:rbac_groups`, which reads groups and their members. It then creates the group and adds engineers under `write:rbac_groups`. That scope would also let it rename or delete the group and remove members later.

**Claude Code settings.** The Claude Code Managed Settings API is in beta, and its two scopes act only on the organization the key is created in. Using `read:claude_code_managed_settings`, the script learns whether managed settings apply organization-wide or by group. It can also read the group order, each group's settings and the default settings for everyone else. With `write:claude_code_managed_settings` it switches to by-group application, creates the team's settings and adjusts the group order. The same scope replaces and deletes group settings, and it sets, replaces and clears the defaults.

**Slack.** Claude Tag is Claude acting as a teammate in Slack. Access for it can be packaged as a Claude Tag Bundle, a named set of things such as connectors and repositories that Claude can use in a channel or workspace. The script reviews current Slack settings and Bundles through `read:claude_tag`. Under `write:claude_tag` it sets up the team's channel and attaches a Bundle. That Claude Tag API scope also removes channels, changes settings, detaches Bundles, and edits a Bundle's instructions, repositories, plugins, credentials and domains.

The finished key holds six scopes, one read and one write for each job.